**A newly added connector is blocked for one Claude Enterprise role**

After an Owner adds a connector to a Claude Enterprise organization, some custom roles may grant it right away while another shows it as "Blocked" though nobody blocked it. That role stays this way until the connector's level is set in it. The explanation is the role's "All connectors" row: a value of "Custom" blocks new connectors by default, whereas "Always allow," "Needs approval" and "Blocked" each pass their own level on to the addition.